Whether a finance plugin can trade on a user's behalf is a question that one Claude marketplace listing answers directly: the plugin is labeled read-only, and the listing says that it never places trades. That statement belongs to ORTEX, the plugin that brings ORTEX's proprietary stock and financial data, led by short interest, inside Claude. The read-only claim comes from the marketplace listing itself.